`details_to_extract` is an example Python variable for legal summarization with Claude. It is a list of strings that defines the fields wanted in the summary. Every string names a category and then gives that category's sub-items in parentheses. Two entries for a sublease agreement show the shape:

```python
details_to_extract = [
    "Parties involved (sublessor, sublessee, and original lessor)",
    "Property details (address, description, and permitted use)",
]
```

In the first entry, "Parties involved" is the category and the three parties are its sub-items.